Henrik recently became a maintainer of an official Model Context Protocol (MCP) SDK. He keeps seeing European cybersecurity law mentioned in project conversations and cannot see why it would touch freely available open source code, or who deals with it on the project's behalf.

The law is the EU Cyber Resilience Act (CRA). The MCP project publishes software, including the official SDKs, that is ultimately intended for commercial activities. For the CRA, the project is supported under the Linux Foundation CRA stewardship framework, described at https://www.linuxfoundation.org/security. To learn what the CRA asks of projects like MCP, Henrik can read the Linux Foundation's CRA guidance for open source projects at https://bestpractices.linuxfoundation.org/regulatory/cra/index.html.